`left_click_drag` is an action in the browser toolset of the Claude API's beta Messages endpoint. Its input, `BetaBrowserLeftClickDragInput`, describes one complete drag: press at `from`, drag to `target`, release. Both endpoints must be coordinate targets of type `BetaBrowserCoordinateTarget`, meaning points in the browser viewport measured in pixels. An element reference is not accepted for either one.

```json
{
  "from": { "type": "coordinate", "x": 120, "y": 300 },
  "target": { "type": "coordinate", "x": 480, "y": 300 }
}
```